**`skills/list` can be incomplete; `skills/get` cannot skip a skill**

In the Model Context Protocol (MCP) Skills extension, `skills/list` is the discovery method, and servers MAY return an empty or partial listing from it. `skills/get`, the lookup by URI, carries a stricter rule: a server MUST respond to it for every skill it serves. Hosts, the applications that expose skills to the model and user, MUST support loading a skill by URI, including a skill that appears in no listing.